**Q: I've done license reviews for years, and the hard calls are always whether copyleft is actually triggered. How does `/ip-legal:oss-review` deal with the gray areas?**

It hands them to an attorney with both sides laid out. The `oss-review` skill in Anthropic's `ip-legal` plugin (anthropics/claude-for-legal) sets a decision posture for cases where a copyleft-trigger analysis turns on a contested question. It gives three examples: AGPL's "interacts over a network," GPL-3.0's "conveying," and the scope of linking under LGPL. In those cases Claude is told to flag the issue for attorney review and to surface the factors cutting both ways. The skill adds that anything flagged as strong copyleft or license-unknown goes to an attorney before the dependency ships or the code is released.